**Q: I've worked with CRM integrations for years. For stale-deal detection, `crm-autopilot` queries `hs_lastactivitydate` on the deal, correct?**

It doesn't. The `crm-autopilot` skill in Anthropic's Small Business plugin detects stale deals with `notes_last_updated`. According to the skill's reference file, `hubspot-fields.md`, `notes_last_updated` is HubSpot's "Last Activity Date" on the deal object. The same file states that there is no `hs_lastactivitydate` property and tells the skill not to look for one. If you are tracing how `crm-autopilot` decides that a deal has gone quiet, `notes_last_updated` is the deal field to inspect.